An access key alone is not enough to connect Gong to Claude Tag; the access key secret that Gong issues with it is needed too. The connect form asks for them in "Claude's access key" and "Claude's access key secret". Together, these two mandatory values make up the connector's credential, and the credential type they form is HTTP Basic.